# Reply to a developer: "We have no cluster and want no token file"

> Our Python service runs on plain VMs with CyberArk Secrets Manager. Can it call the Claude API with its SPIFFE identity, and can the token stay out of the filesystem?

Yes to the first part, and yes with conditions to the second.

CyberArk is now Idira, and the SPIFFE implementation in its Secrets Manager is Secure Workload Access (SWA). Your service would exchange an SWA-issued token for an Anthropic access token through Workload Identity Federation. Kubernetes is not a requirement. Pods, VMs and bare-metal hosts all qualify, provided the SWA Agent is running on the host where your service runs.

On the SWA side you need a trust domain with a node group that gives the service its SPIFFE ID. SWA then issues a JWT-SVID (SPIFFE Verifiable Identity Document), a short-lived JSON Web Token containing that ID. This is the token that gets exchanged.

The standard setup has spiffe-helper maintain the JWT-SVID in a file for the Anthropic SDK. To fetch it in your own code instead, use a token provider: a function you pass to the SDK that gets the JWT-SVID from the SWA Agent and keeps it in memory. Two conditions apply. It needs a third-party SPIFFE library, and it isn't available in every language, so confirm support for Python before committing.

Watch the identity as well. With the file, SWA identifies spiffe-helper. With a token provider, the federation rule must match your workload's SPIFFE ID, which can differ from spiffe-helper's.